**How should a Claude Code plugin command refer to files that ship inside the plugin?**

Build the path from `${CLAUDE_PLUGIN_ROOT}`, the environment variable that Claude Code plugin commands use for portable paths to bundled files. The example commands in the plugin-dev plugin's command-development skill, in Anthropic's claude-plugins-official repository, apply it to several kinds of resources: scripts under `${CLAUDE_PLUGIN_ROOT}/scripts/`, templates under `${CLAUDE_PLUGIN_ROOT}/templates/` and configuration under `${CLAUDE_PLUGIN_ROOT}/config/`. These three lines come from different example commands:

```markdown
!`node ${CLAUDE_PLUGIN_ROOT}/scripts/quality-check.js $1`

Template structure: @${CLAUDE_PLUGIN_ROOT}/templates/api-documentation.md

Deployment configuration for $1: @${CLAUDE_PLUGIN_ROOT}/config/$1-deploy.json
```

The first executes a bundled script with the inline bash syntax, and the other two reference bundled files with the `@` syntax. `$1` is the command's first argument.